**Design Note: Efficiency Targets for Routing Tickets with Claude**

This note records the efficiency measures for a support system in which Claude classifies and routes incoming tickets. They cover the stage before routing, the prompt itself, and the work that follows.

**Before routing.** Some potential tickets are resolved through self-service options and never enter the router. Their share is the self-service deflection rate, and a high value signals effective triage ahead of routing. The target range is 20–30 percent; top performers deflect 40 percent or more.

**Inside the prompt.** Prompt efficiency describes how well Claude routes when it receives minimal context. The criterion is relevant in situations where keeping the token count low is crucial. To test it, vary the amount of context supplied and measure routing accuracy at each level. The goal is at least 90 percent accuracy when the model sees only the ticket title and a brief description.

**At assignment.** Time-to-assignment tracks how soon a submitted ticket has an owner. Leading systems often average less than 5 minutes, and an LLM implementation can route almost instantly. Shorter waits here generally speed up resolution and raise customer satisfaction.

**After assignment.** Agent productivity is tracked as tickets resolved per agent per day or per hour, and a new routing system should aim to lift it by 10–20 percent. Cost per ticket is the average cost of resolving one ticket. Its benchmarks vary widely, but many organizations aim for a 10–15 percent reduction once improved routing is in place.